**Auditing how requests end before an upgrade**

While preparing an older integration for a Claude 4.6 model or Claude Mythos Preview, look at the final turn of each Claude API request. If your code supplies assistant text there to start Claude's reply, the pattern needs replacing. It is known as a prefilled response, and it is unsupported on the last assistant turn beginning with those models. Earlier Claude generations allowed it, which is why migrating away from prefilled responses is part of moving to current models.